**After an async sweep over all our Claude message batches, I need to log success or failure. What are my hooks in Java?**

The Anthropic Java SDK gives you two. In both, `pageFuture` is the `CompletableFuture<BatchListPageAsync>` from `client.async().messages().batches().list()`. One option is an `AsyncStreamResponse.Handler<>`, whose `onComplete` receives an `Optional<Throwable>` that you test with `error.isPresent()`:

```java
pageFuture.thenAccept(page -> page.autoPager().subscribe(new AsyncStreamResponse.Handler<>() {
    @Override
    public void onNext(MessageBatch batch) {
        IO.println(batch);
    }

    @Override
    public void onComplete(Optional<Throwable> error) {
        IO.println(error.isPresent() ? "Sweep failed" : "Sweep finished");
    }
}));
```

The other option uses futures. Call `onCompleteFuture()` after `subscribe(...)`, then test `error != null` inside `whenComplete`:

```java
pageFuture.thenAccept(page -> page.autoPager()
    .subscribe(batch -> {
        IO.println(batch);
    })
    .onCompleteFuture()
    .whenComplete((unused, error) -> {
        IO.println(error != null ? "Sweep failed" : "Sweep finished");
    }));
```

`AsyncStreamResponse` is imported from `com.anthropic.core.http`. Mind the differing checks: the handler wraps the error in an `Optional`, while the future passes a value that may be null.